**I'm looking at VeriActa in the Claude marketplace and I assume it's a single thing, basically a link out to their site. Have I got that right?**

No. The VeriActa plugin for Claude includes two components, and their names differ only in capitalization. The first, written Veriacta with a capital V, is a connector, and it connects to veriacta.ai. The second, written veriacta in lower case, is the component for answering questions about the law of European countries and of the EU. Both appear under "What's included" on the plugin's marketplace listing. The connection to veriacta.ai that you noticed is therefore one of two parts, and the legal question-answering component comes with it in the same plugin.